Mei builds an internal dashboard for a fintech team. After an operator edits a trusted identity provider, she wants the screen to show its current settings and how key fetching is going, and she had planned a second lookup for that.

The edit's response already has the data. A successful call to the Claude API's beta Update Federation Issuer endpoint, `POST /v1/organizations/federation_issuers/{federation_issuer_id}`, returns the `BetaFederationIssuer` object, the record of a registered external OIDC provider. Its fields include `id`, `name`, `issuer_url`, `jwks`, `check_jti`, `max_jwt_lifetime_seconds`, `archived_at`, `jwks_polling_disabled_at` and `poll_status`. An excerpt of a 200 response:

```json
{
  "id": "fdis_01SDCCSbTxrXDpWc1phhtcfK",
  "name": "github-actions",
  "poll_status": {
    "consecutive_failures": 0,
    "last_fetched_at": "2019-12-27T18:11:19.117Z",
    "next_poll_at": "2019-12-27T18:11:19.117Z"
  }
}
```

Mei displays `consecutive_failures`, `last_fetched_at` and `next_poll_at` from `poll_status`. Her backend makes the call with an `org:admin` OAuth access token, as Admin API keys are not accepted.